**Worked Example: Researching a Ceramic Mug with Keyword Research for Etsy**

Consider a seller who makes ceramic mugs and has not yet written an Etsy listing. The seller has added Keyword Research for Etsy, a Claude marketplace plugin whose listing says that it finds phrases for a product, sets estimated searches against competing listings on one map, shows what top listings use, and saves good phrases to the seller's own keyword list.

**Step 1: gather ideas.** The seller asks for keyword ideas for a handmade ceramic mug. This request fits the find-keywords skill, which is meant for research before or without writing a listing. It finds Etsy keywords and tag ideas, and if the seller is signed in, it includes estimated searches and competing listings.

**Step 2: look at the leaders.** Picking the phrase "handmade ceramic mug", the seller asks what ranks for it. The learn-from-top-listings skill is built for this question. It shows how the top Etsy listings for that search phrase word their titles and tags and what they charge, and it finds words that the seller can apply to their own mug.

**Step 3: save the results.** Finally, the seller asks to save the most useful phrases. The keep-keyword-list skill handles this by saving them to the seller's own Etsy keyword list in MakeBox. A seller who already has an eRank export can paste phrases from it or import the eRank CSV through the same skill, and can later ask it to show the list or clean it up.